**I edited a settings file for Claude Code. How do I know it actually got picked up?**

Run `/status` inside Claude Code and look at the **Status** tab. It includes a line called `Setting sources`, which lists the settings sources in use, with entries such as `User settings` (your `~/.claude/settings.json`) or `Project local settings` (the project's `.claude/settings.local.json`). If the source you edited is listed, it is active.

One detail can mislead you: the line skips empty files. A settings file that exists but holds nothing won't appear there, so a missing entry doesn't always mean Claude Code failed to find the file. To see settings entries that Claude Code rejected, run `claude doctor`.